A download chip is what the claude-api skill's full eval viewer, `build-report.mjs`, shows for an attachment outside the kinds it previews (`image`, `svg`, `html`, `pdf`, `json`, `text`). Such attachments use the `file` kind, with docx and pptx as typical examples. Size is a separate limit: attachment paths under about 2 MB are inlined into `report.html`, while larger ones stay as download links.